To have Claude write up ideas in an agreed format, an organization can turn that format into a skill. Someone technical builds the skill and a lead signs off on it. The format can ask for five things: the problem, the outcome being proposed, which users and systems are affected, the constraints, and any questions still open. Anthropic's AI-native SDLC playbook describes this as the template for `intent.md`, the proto-spec that begins its development loop.